**My budget spreadsheet assumes prompt cache reads cost a flat 10% of input on any Claude model. Somebody said that's wrong. Where do I check the real rates, and the batch discount too?**

Your colleague is right: the cache read price depends on the model. Ten percent of the base input price is the general rate, but Claude Fable 5.1 charges 2.5% ($0.25 per million tokens against $10 for input), and Claude Opus 5.6 charges 5%.

Check your figures against the Pricing page of the Claude Platform docs, https://platform.claude.com/docs/en/about-claude/pricing. It holds the full price list, and both prompt caching rates and batch discounts are part of it. For the batch column, Batch API requests on Claude Fable 5.1 get 50% off input and output.